Two partners building a screenplay-feedback service disagree about their options memo. The reports are long, writers wait for them, and the Claude API's fast mode, which produces output faster at a higher cost, fits that shape. One partner wants it deleted to avoid a budget argument. The other wants it as the headline.

Both are mistakes, since hiding a paid lever is as wrong as pushing it. A lever that costs money but fits the workload keeps its line, marked as costing more. Wherever the memo states prices, this line carries its price too, taken from current Claude API pricing and not from memory. If the price exceeds the partners' cost limit, the lever stays, labeled "above your cost limit". The same treatment applies to pre-warming, a longer cache duration, keep-alives, hedged requests, concurrent subagents, a larger model or a higher effort level.